**Does skipping permissions also skip hooks?**

*Doesn't `--dangerously-skip-permissions` turn off everything in Claude Code, blocking hooks included?*

It doesn't. A hook that returns `permissionDecision: "deny"` blocks the tool even with that flag or in `bypassPermissions` mode. `PreToolUse` hooks, which run before a tool executes, fire ahead of any permission-mode check in every permission mode, `dontAsk` included. That ordering lets you enforce policy that users can't escape by changing their permission mode.

One exception involves mods. A mod can approve a call that the hook blocked when the machine has no managed settings and no `managed-mcp.json` file, and the session doesn't use `/login` credentials for a Team or Enterprise plan. In plan mode, that approval is limited to read-only calls.